**I'm building two things on the Claude API: a tutoring chat that students return to all semester, and an agent that makes tool call after tool call on one big job. Would threshold compaction suit either?**

Both match what it's ideal for. Threshold compaction is the beta feature in which the API automatically summarizes older context once input tokens reach a threshold you set. Your tutoring app is the first target case: a chat-based, multi-turn conversation in which a user stays in a single chat for a long period. Your agent is the second: a task-oriented prompt that needs a lot of follow-up work, often tool use, and might exceed the context window.

In the Messages API, opt in with the `compact-2026-01-12` beta header and a `compact_20260112` edit under `context_management.edits`.